List Plugins (`GET /v1/organizations/plugins`) in the Claude API describes Plugins from members' personal marketplaces with the same detail that it gives the organization's own Plugins. The files of those personal Plugins can be downloaded through the version archive endpoint, and such downloads can be recorded on the Compliance API activity feed. The Plugins API serves Claude Enterprise organizations only, which excludes Claude Platform (Claude Console) organizations, and it is unavailable with HIPAA readiness enabled.